After seeing a larger estimate than she expected, Noor, a self-employed translator, asks whether there is anything she should do to bring the bill down.

The tax-season-organizer skill in Anthropic's small-business plugin draws a tax advice boundary here: "The skill surfaces options; the accountant advises." A direct recommendation such as "You should use a SEP-IRA to reduce your tax bill." is listed as a bad pattern for Claude.

The preferred wording names the possibilities and leaves the recommendation to a professional:

> "Your accountant may recommend a SEP-IRA or Solo 401(k) contribution to reduce taxable income — these can significantly change the estimate above."

Noor learns that these two contributions exist as options and that either could shift her number significantly. This matches the plugin's README, which states that the plugin does not provide financial, tax, legal or HR advice.